`claude_tag_credentials_not_enabled` is an HTTP 403 error code in the beta Claude Tag API. It states that Bundle Credentials are not enabled for the organization. An organization owner can delete the credential in claude.ai. The details type, `BetaClaudeTagCredentialsNotEnabledErrorDetails`, holds one field, the error code itself.

```
BetaClaudeTagCredentialsNotEnabledErrorDetails
  error_code: "claude_tag_credentials_not_enabled"
```